Before wiring anything into her application, Sofia wants a quick terminal check of which revisions exist for a translation skill her team uploaded. She has an Anthropic API key in her shell and the skill's ID in her notes.

A single curl command against the Claude API does it, using the List Skill Versions endpoint from the beta reference:

```bash
curl https://api.anthropic.com/v1/skills/$SKILL_ID/versions \
    -H 'anthropic-version: 2026-10-21' \
    -H "Authorization: Bearer $ANTHROPIC_API_KEY"
```

She sets `SKILL_ID` to the skill's identifier and `ANTHROPIC_API_KEY` to her key. The host is `api.anthropic.com`, the version header is `2026-10-21`, and the key travels as a bearer token in the `Authorization` header. The request is a GET, so it needs no body, and the JSON reply lists the versions under `data`.